**Accepted values for `CLAUDE_CODE_TOOL_MEMORY_LIMIT`**

`CLAUDE_CODE_TOOL_MEMORY_LIMIT`, which caps the memory of tool commands in Claude Code v2.1.233 or later on Linux and WSL, reads a size written as a number of bytes or with a `K`, `M`, `G`, or `T` suffix. Five values switch the cap off: `0`, `off`, `false`, `no`, and `none`. Anything else that Claude Code cannot read as a size is ignored, with `4e9` as an example.

```bash
export CLAUDE_CODE_TOOL_MEMORY_LIMIT=4G    # cap on
export CLAUDE_CODE_TOOL_MEMORY_LIMIT=off   # cap off
```